Setting `params.thinking.block_binding.prefix_mismatch_behavior` to `"error"` exposes invalid thinking blocks in Claude's Message Batches. An item with that value resolves as `errored` when a block fails the prefix check, which tests that content before the block hasn't changed since Claude produced it. Without the setting (beta `thinking-binding-controls-2026-08-01`), the item never gets the "bound to a different conversation" 400 error, even with invalid blocks inside: they are dropped or, on some models, can be let through.

```json
{
  "params": {
    "thinking": {
      "type": "adaptive",
      "block_binding": {
        "prefix_mismatch_behavior": "error"
      }
    }
  }
}
```